Errors in compliance applications carry regulatory consequences, which makes extended reasoning and reliability critical. According to Anthropic's customer case study, those two qualities were the specific reasons Parcha's team picked Claude. By the time the company adopted an agent framework, it had two years of experience building with Claude models, and proven results together with deep familiarity led it to the Claude Agent SDK.